The developer of a point-of-sale testing rig is sketching an architecture diagram. Claude will click through the register software, but two boxes are still blank: which machine actually moves the mouse, and where the screen captures are saved.

Both boxes belong on the developer's side. The computer use tool on Claude Platform is client-side, which means Claude only requests actions and the application runs every call in an environment that the developer controls. Screenshots and files are captured and stored in that environment, and Anthropic doesn't store them. The tool is also eligible for zero data retention (ZDR), though restrictions apply to Covered Models. In practice, the rig declares `{"type": "computer_toolset_20260801"}` in `tools`, executes each `tool_use` block against its own desktop, returns one `tool_result` block per call, and calls the Messages API again.